A Claude Cowork user may hear that a new app integration is approved and live, yet be unable to use it. One likely explanation is that the user hasn't linked a personal account, a step many of these integrations need from every individual. To head this off, the administrator's announcement should come with authentication directions whenever individual OAuth setup is required. The integrations in question are connectors, which let Claude pull data from apps and services and act inside them.